After signing in with `ant auth login`, a developer building a podcast show-notes agent finds that Terraform keeps acting as some other identity. Switching profiles changes nothing, and no warning appears. Months earlier she had added an export line for an old key to her shell startup file.

The Anthropic Terraform provider (`anthropics/anthropic`, in beta) on the Claude API lets an exported `ANTHROPIC_API_KEY` or `ANTHROPIC_AUTH_TOKEN` take precedence over every profile, and it does so silently. A profile is a named set of credentials, such as the one a login creates. She can unset the variable, or pin the profile in the provider block, which is the one case where the exported value doesn't win:

```hcl
variable "organization_id" {
  type = string
}

provider "anthropic" {
  organization_id = var.organization_id
  profile         = "default"
}
```